**How to turn a product photo into a shareable Canva design (Enterprise)**

These steps follow the Canva Connect API reference in the canva-creator skill, part of Anthropic's small-business plugin. Autofill, used in step 2, is listed there as Enterprise-only.

**1. Upload the photo.** For a product photo on the user's Desktop or file system, initialize an upload with the base64-encoded filename:

```
POST /asset-uploads
{ "name_base64": "<base64(filename)>", "types": ["image/jpeg"] }
```

The response holds a job ID and a presigned `upload_url`. Send the raw file bytes to that URL with `PUT`, then poll `GET /asset-uploads/{job_id}` until `status == "success"` and capture `asset.id`. Files may be `image/jpeg`, `image/png` or `image/webp`, up to 100 MB.

**2. Autofill a brand template.** Autofill populates the template's variable fields and creates a new design:

```
POST /autofills
{
  "brand_template_id": "<template_id>",
  "title": "Summer Sale — Post 1",
  "data": {
    "Headline": { "type": "text", "text": "Summer Sale: 30% off candles" },
    "ProductImage": { "type": "image", "asset_id": "<uploaded_asset_id>" }
  }
}
```

The job comes back as queued. Poll `GET /autofills/{job_id}` until it succeeds, and keep `result.design.id`.

**3. Export before previewing.** Do not show the thumbnail from the autofill response. That `design.canva.ai/...` link is an authenticated CDN URL that expires within minutes, after which an embedded markdown image becomes a broken "Show Image" placeholder. Export every design first:

```
POST /exports
{
  "design_id": "<design_id>",
  "format": {
    "type": "png",
    "export_quality": "regular",
    "pages": [1]
  }
}
```

**4. Collect the link.** Poll `GET /exports/{job_id}` until `status == "success"`, then take `urls[0]` from `urls[]` as the preview link and HubSpot attachment URL. The reference describes this export URL as permanent and safe to embed in chat previews, attach to HubSpot posts and share with the owner.